**My reporting script should only look at members' requests for higher Claude Enterprise limits, never act on them. What's the smallest permission, and which Python calls do I use?**

Ask your primary owner for an Enterprise Admin API key with just the `read:spend_limits` scope, which covers both read calls in the Spend Limits API. In the Python SDK, `list` returns a result that you loop over directly, and `retrieve` fetches a single request by ID through `GET /v1/organizations/spend_limit_increase_requests/{id}`.

```python
import anthropic

client = anthropic.Anthropic()
requests = client.beta.organization.spend_limits.increase_requests

for increase_request in requests.list(status=["pending"], limit=50):
    print(f"{increase_request.id}: {increase_request.status}")

one = requests.retrieve("slir_01AbCdEfGhIjKlMnOpQrSt")
print(one.status)
```

Approving or denying requires the separate `write:spend_limits` scope, which this script doesn't need.